Being reachable from application code does not make a library internal stable. If something is technically public but was never meant or documented for outside use, a minor release of Anthropic's TypeScript library for the Claude API is allowed to alter it. The same goes for breaking changes that most users, by a vast majority, are not expected to feel in practice. Both are exceptions to the SemVer conventions that `@anthropic-ai/sdk` generally follows, even though the package aims for smooth, backward-compatible upgrades.